Which cases dropped after the prompt rewrite? A language-school developer asks this about her Claude-powered placement-test grader, and the skill folder on her machine lacks the full report viewer.

`build-report-lite.mjs`, the Claude API skill's fallback eval report builder, is always extracted with the skill, so it is there when `build-report.mjs` is not. Run with `node` or `bun` from the skill's `shared/evals/report/` folder, it writes a single static `report.html` containing:

- a per-variant summary
- a sortable per-case table with the primary metric per variant, split, tags and prompt
- a link to each trace file, which is the per-case transcript

She can compare `baseline` with `v1` in that table. The lite report has no inlined transcripts and no charts, so she reads a conversation by opening its linked trace file.